**What do I tell the project's owner? The Compliance API won't delete their project, and it turns out one thread is still hooked up to their desktop.**

For a project in the new projects experience, a thread connected to the owner's computer makes `DELETE /v1/compliance/apps/projects/{project_id}` fail with 409 Conflict. Ask the owner to do any one of these:

- disconnect the computer from the thread in Claude
- resolve the thread
- delete the thread

Then send your delete again.

As an alternative, the owner can in most cases delete the project in Claude directly. That delete can also leave some sessions behind. If neither route works, contact your Anthropic representative and include the `request-id` response header from the failed call.